A session-level pause set in self-hosted Claude Managed Agents 0.14.0 doesn't hold across an upgrade, so the paused session can run again on the new release. The way to keep it stopped is to pause its agent, and you need to do that before you upgrade. An agent pause reaches further than the earlier session pause did, because it stops all of that agent's sessions.